**Q: I assumed dynamic workflows in Claude Managed Agents were opt-in. I created an agent with the `multiagent_20261001` type, never mentioned `workflows`, and someone says they're on. Who is right?**

Your colleague is. On the `multiagent_20261001` type in Managed Agents (beta), `workflows` is enabled by default. The setting controls dynamic workflows, the ability to start a workflow run for work with many pieces. It ends up on in these cases:

- You create the agent with this type and either omit `workflows` or send `workflows: null`.
- You switch an existing agent to this type, again omitting `workflows` or sending `workflows: null`.
- An update sends `workflows: null`.

A null value is therefore never a way to turn the feature off. The off switch is `workflows: {"type": "disabled"}`.